**The Agent Proxy CA script**

This CA script creates the interception CA (certificate authority), the serving CA and the listener certificate for Claude Code's self-hosted Agent Proxy (public beta) on a Linux VM. Save it as a file, set `PROXY_SAN` to the address that runners connect to, written as `DNS:<host>` or `IP:<address>`, and run the file as root with `bash`. All three certificates last five years (1825 days). A final `OK` means the certificate verified and the files are in place.

```bash
#!/bin/bash
set -euo pipefail
umask 077
PROXY_SAN='DNS:<proxy-host>'
DEST=/etc/agent-proxy
OWNER=agent-proxy
WORK=$(mktemp -d)
trap 'status=$?; rm -rf "$WORK"; [ "$status" = 0 ] && echo OK || echo FAIL' EXIT
case $PROXY_SAN in *'<'*) echo 'Set PROXY_SAN first' >&2; exit 1 ;; esac
if [ -e "$DEST/interception-ca.pem" ] || [ -e "$DEST/tls.crt" ]; then
  echo "$DEST already holds certificates" >&2; exit 1
fi
case $DEST in /*) ;; *) echo 'Set DEST to a full path' >&2; exit 1 ;; esac
GROUP=$(id -gn "$OWNER")
[ -d "$DEST" ] || install -d -m 755 "$DEST"
if [ ! -O "$DEST" ] || [ -n "$(find "$DEST" -prune \( -perm -020 -o -perm -002 \))" ]; then
  echo "Another account owns or can write $DEST" >&2; exit 1
fi
[ -w "$DEST" ]
cd "$WORK"

printf '%s\n' '[req]' 'distinguished_name=dn' '[dn]' '[ca]' 'basicConstraints=critical,CA:TRUE' \
  'keyUsage=critical,keyCertSign,cRLSign' 'subjectKeyIdentifier=hash' > ca-conf
for ca in interception-ca serving-ca; do
  openssl req -x509 -config ca-conf -extensions ca -newkey rsa:3072 -nodes -days 1825 \
    -subj "/CN=Agent proxy $ca $(date -u +%Y%m%d%H%M%S)" -keyout "${ca}-key" -out "${ca}.crt"
done
cat interception-ca-key interception-ca.crt > interception-ca.pem

openssl req -new -config ca-conf -newkey rsa:2048 -nodes -subj "/CN=agent proxy" \
  -keyout tls.key -out tls-request
printf '%s\n' "subjectAltName=$PROXY_SAN" 'extendedKeyUsage=serverAuth' \
  'authorityKeyIdentifier=keyid' > tls-ext
openssl x509 -req -in tls-request -CA serving-ca.crt -CAkey serving-ca-key \
  -set_serial "0x$(openssl rand -hex 16)" -days 1825 -extfile tls-ext -out tls.crt
openssl verify -CAfile serving-ca.crt -purpose sslserver tls.crt
if grep -l 'PRIVATE KEY' ./*.crt; then exit 1; fi

install -m 644 interception-ca.crt serving-ca.crt "$DEST"
install -m 600 -o "$OWNER" -g "$GROUP" tls.key interception-ca.pem "$DEST"
install -m 644 tls.crt "$DEST"
```